Which identity should be able to poll for environment work items on Claude Platform on AWS, acknowledge and heartbeat them, stop them and post their results? Only a principal that runs self-hosted environment workers. AWS IAM groups those five operations under one action, `ProcessEnvironmentWork`, in the `aws-external-anthropic` namespace. A team setting up a self-hosted sandbox worker can obtain the action from a managed policy that includes it, named `AnthropicSelfHostedEnvironmentAccess`.